A solo developer running an invoicing tool for freelancers wants something like a dated receipt from Anthropic: a small item she can file today and use next quarter to challenge the access-event history if it looks different.

The checkpoint plays that role. It belongs to the transparency log on Claude Platform, a beta part of Access Transparency that is available to eligible customers and read through the Compliance API. A checkpoint is a short text document giving the log's origin, size and root hash, signed by one or more of the log's signing keys. Anthropic publishes a new one whenever the organization's log grows.

She verifies the current checkpoint and stores it somewhere durable. Next quarter she can demand proof that the current log still contains everything the saved checkpoint covered, unchanged and in the same order. A removed or rewritten entry that it covered cannot go unnoticed.